A `.env` file is the recommended place for a Python MCP (Model Context Protocol) client to store API keys securely. The Python MCP tutorial client keeps its Anthropic key there and excludes the file from version control:

```bash
echo "ANTHROPIC_API_KEY=your-api-key-goes-here" > .env
echo ".env" >> .gitignore
```

Key storage is one of three security best practices for such a client. The other two are validating the responses that come from the server and being cautious with tool permissions.